# The bundled web search connector in Claude Desktop on 3P

Claude Desktop on 3P (third-party) lets administrators define MCP servers through the managed-configuration key `managedMcpServers`. An entry either names a transport or sets `server` instead, which turns on a connector bundled with the app. Setting `server` to `websearch` enables the connector that the in-app configuration window labels **Web search**.

This connector exists for inference providers that have no built-in search, and it performs the search from the user's device. A deployment on the Anthropic API or Vertex does not need it, because the model's built-in web search is available there.

Every `websearch` entry must say which search service to use. The required `provider` field takes one of four values: `brave`, `tavily`, `exa` or `custom`. The three named services each expect an auth header:

| `provider` | Auth header |
| - | - |
| `brave` | `X-Subscription-Token` |
| `exa` | `x-api-key` |
| `tavily` | `Authorization` (Bearer …) |

The API key in that header is a credential. It should therefore be printed by the script named in `headersHelper` and not stored in the entry's static `headers`.

`custom` is the one provider that does not need an auth header. It works with the `customUrl` field, which names a POST endpoint that accepts `{q}` JSON and returns a `results[]` array. With any other provider, `customUrl` goes unused.

A small entry for Exa looks like this:

```json
{
  "name": "search",
  "server": "websearch",
  "provider": "exa",
  "headersHelper": "/opt/acme/exa-auth.sh"
}
```